A law clinic student starting research needs to know which leads are shaky, such as whether a state has enacted a specific statute on an issue or relies on common-law doctrine alone. In Anthropic's claude-for-legal repository, doubts of this kind are written into the research roadmap as bracketed `[UNCERTAIN: ...]` flags. Claude is instructed to add one whenever it is unsure of a source's relevance or currency instead of concealing the doubt. The instruction belongs to the legal-clinic plugin's `research-start` skill.